**Q: I assume I need an API key before I can run anything in the single-agent-loop-kit support-desk example. Right?**

No. The first check in the support-desk runbook of anthropics/single-agent-loop-kit uses an offline stand-in model. It needs Python 3.10 or newer and nothing else: no key, no install and no spend.

```bash
cd single-agent-loop-kit/examples/support-desk
KIT_MODEL=fake python3 evals/run_eval.py --variant smoke
```

The run should end with `19 tasks ran on the offline stand-in model, 0 harness errors. The plumbing works.` That message confirms the plumbing only. The stand-in follows keyword rules, so the run is not scored. A credential becomes necessary later, for the live runs that call a Claude model.